On a ski rental shop's site, a "choose your boot size" screen sits between the return from Claude and the completed login. Customers who linger over it, or press refresh, end up with a failed login.

The failure comes from the one-time code. In Sign in with Claude, a Beta Service, an approved sign-in sends the browser from `auth.claude.com` to the app's redirect URI like this:

```text
https://app.example.com/claude/callback?code=AUTH_CODE&iss=https%3A%2F%2Fidentity.anthropic.com%2Fusers&state=RANDOM_STATE
```

The `code` is single-use and expires after 5 minutes. A slow form can outlast it, and a refresh can try to spend it twice. The shop's back end should check `state`, `iss`, and `error`, then exchange the code at the token endpoint, `https://auth.claude.com/v1/oauth/token`, right away. The boot-size question can wait until the customer is signed in.